**Q: Since Claude Whiteboards is in beta, I figured using it doesn't eat into my usage. True?**

That isn't the case. Claude Whiteboards counts toward your plan's usage limits, just like the rest of your work with Claude. The beta label doesn't exempt it.

The feature is a shared board where Claude organizes your ideas into diagrams, flows, and groups, and it's offered on Pro, Max, Ultra, Team, and Enterprise plans. Whichever of those plans you have, treat whiteboard work, such as mapping a process or planning a launch with Claude, as part of the usage that your plan limits.